A volunteer at a community library in Ghent keeps a printed sheet telling visitors how to reach the companies behind the online tools they use. For Anthropic, the maker of Claude, he has been collecting guesses from patrons and now wants to list the one channel officially named for people in the European Union.

Only one entry is needed. Anthropic's single point of contact for EU users under the DSA is the chat tool on the Claude Help Center page called "Designated Point of Contact for Users in the EU". On his sheet, the volunteer writes that title and a short direction: visit this page in the Claude Help Center and use the chat tool to open a support inquiry. A patron in the EU who follows that direction reaches the contact point that Anthropic has designated under the DSA.